Setting up an Enterprise Frontier Safeguards (EFS) platform on Claude models on Google Cloud (Google managed) takes four tools: the gcloud CLI, the `ant` CLI, `jq`, and Terraform 1.9 or later. A platform is a company that serves Claude to its own end customers, and EFS is in beta. The gcloud CLI must be signed in:

```bash
gcloud auth login
```

A platform that uses domain-restricted sharing or VPC Service Controls should talk to its Anthropic account team before starting.